**Q: I've worked through the individual features in the Claude Cookbook chief of staff notebook. How do I run the whole agent in one go?**

The combined demo in that notebook (published September 12, 2025, using the Python Claude Agent SDK) needs a single awaited call to `send_query`, a function imported from `chief_of_staff_agent.agent`:

```python
from chief_of_staff_agent.agent import send_query

result, messages = await send_query(
    "/budget-impact hiring 3 senior engineers. Save your insights by updating the 'hiring_decision.md' file in /output_reports or creating a new file there",
    output_style="executive",
)
```

`send_query` is the notebook's own wrapper around the agent loop, and it returns `result` and `messages`. It takes four parameters: `prompt`, `continue_conversation`, `permission_mode` and `output_style`. The system prompt, max turns, allowed tools and working directory are set in `agent.py`. The `/budget-impact` prefix is a custom slash command that expands into a full prompt.